**Q: We moved all our Claude Admin API automation over to access tokens. Should I leave "Allow API keys to perform sensitive actions" enabled just in case?**

Turn it off. That Claude Console setting should be disabled once nothing needs it. It's an exception for tools that can't send an access token and for automated jobs that have to manage admins. While it stays on, anyone who finds a leaked API key can make sensitive requests, meaning ones that change access, weaken protections, or move data.

Check one thing first: a token from a federation rule with the `org:admin` scope can't manage admins, so confirm that no job still needs a key for that. The switch is on the Security page at https://platform.claude.com/settings/security.